**Execution traces in Agent Skill refinement**

When refining an Agent Skill, the agent's execution traces, which show the steps it took, deserve reading along with its final outputs. If a trace shows time wasted on unproductive steps, there are three common causes:

- Instructions that are too vague, so the agent tries several approaches before finding one that works
- Instructions that don't apply to the current task, which the agent follows anyway
- Too many options presented without a clear default